**Q: I found the Claude Agent SDK for TypeScript on GitHub, so I assume it's under MIT or Apache like most public repos. Is that right?**

No. The LICENSE.md file in the repository anthropics/claude-agent-sdk-typescript names neither of those licenses. Its full text reads: "© Anthropic PBC. All rights reserved. Use is subject to Anthropic's Commercial Terms of Service." Anthropic PBC is therefore the copyright holder and reserves all rights in the SDK, which is the package `@anthropic-ai/claude-agent-sdk` for building AI agents programmatically with Claude Code's capabilities. The license file sets out no conditions of its own beyond that statement. It links to the document that governs use of the SDK, Anthropic's Commercial Terms of Service, at https://www.anthropic.com/legal/commercial-terms.